**Decision guide: which Python accessor owns the call in the Claude Admin API?**

Several Admin API tasks start from an accessor other than the obvious one. All of the accessors below extend `client.beta.organization`, available in SDK releases from August 26, 2026 on.

**Is the goal to link an encryption key to a workspace?** Start from `workspaces`, even though the key is an external key. A customer-managed encryption key (CMEK) is attached by updating the workspace, and `external_keys` is not involved in that call:

```python
client.beta.organization.workspaces.update("<workspace-id>", external_key_id="ekey_...")
```

**Is the goal to read rate limits?** Decide the scope first. For the whole organization, use `client.beta.organization.rate_limits.list(model=..., group_type=...)`, which calls `GET /v1/organizations/rate_limits`. For one workspace, go through the parent and pass its ID:

```python
for limit in client.beta.organization.workspaces.rate_limits.list(workspace_id):
    print(limit)
```

On API version `2026-10-21`, rate limit responses no longer include the `group_type` field, and no error reports its absence; read `group.type` instead. The `group_type` query parameter is unchanged.

**Is the goal to read usage or cost?** Go through `analytics`. The beta accessors `client.beta.organization.analytics.usage` and `client.beta.organization.analytics.cost` each have a `list` method. The legacy usage and cost reports have no SDK accessor and need raw HTTP.

**Is the goal to describe the organization itself?** No sub-resource is needed. `client.beta.organization.retrieve()` maps to `GET /v1/organizations/me`.